A contractor named Wen is maintaining an early Java integration with Claude. Parsing has been brittle on timestamps and on fields that can take several shapes, and he wants to inspect or replace the body of a request directly.

Anthropic Java SDK 1.1.0, released 2025-04-03, targeted these areas. It made datetime deserialization more lenient and union deserialization more robust, a union being a type that can be one of several variants. It exposed a request body setter and getter, and it added an enum validation method. On the API side, it extracted ContentBlockDelta events into their own schemas. Wen should upgrade to 1.1.0 for these changes, and if his code handles ContentBlockDelta events, he should review it against the separated schemas.